Engraving and label text on a product can come out softer after an upscale in QuickDesign, whereas faces hold up reasonably well. The QuickDesign skill in the claude-plugins-community repository pairs this warning with a description of how the upscaler works: it adds no detail, and rather makes up plausible textures from neighborhood context. The model that the caution applies to is the Topaz video upscaler, `topaz-video-upscale`.